**Q: Had any real MCP clients added install consent prompts before this became a requirement?**

Yes, two are cited in SEP-1024, the Model Context Protocol (MCP) proposal created on 2025-07-22 about local server installation security. Visual Studio Code had addressed the risk by implementing consent dialogs. Cursor likewise supported a consent dialog for one-click installation of local MCP servers. The proposal's concern was that, with no explicit security requirements in the MCP specification, other client implementers could unknowingly build vulnerable installation flows and expose end users to system compromise. SEP-1024 therefore made consent dialogs a requirement for MCP clients that support one-click local server configuration.